Puzzled by a flagged-message report about a materials-science assistant, a developer starts an email with "As you can see in the third reply..." and wonders whom to address and whether to paste the conversation.

Under Enterprise Frontier Safeguards (beta), the report is a Safety Case, and the contact for it is the organization's Anthropic account team. The email should quote the Safety Case's ID, which lets Anthropic find the right one. There is no need to quote or attach a Transcript of the flagged messages.

The opening line should change, because the recipients can't see that third reply. Enterprise Frontier Safeguards requires Anthropic Human Review to be off, and without it the people at Anthropic who handle a Safety Case see limited details, such as its ID, its category, and any proposed action. They can't read the organization's Transcripts.